Correcting a wrong cost code on a claude.ai project won't repair the spend already recorded under it. In a Claude Enterprise report from the Usage and Cost Analytics API, each piece of usage stays with the value its project held at the moment of use. The same goes for a code added late or deleted afterward. Because of this, put the project tag in place ahead of the first work in the project. Grouping by project tag is a beta feature.